**Q: How do I estimate whether our longest sessions need `limits.max_event_read_bytes` changed? One has about 30,000 turns. Self-hosted Claude Managed Agents 0.16.0.**

As a rough guide, 10,000 turns take about 140 MB of events, which puts a 30,000-turn session near 420 MB. That falls within the range that needs action: when upgrading from 0.16.0 or earlier, a session holding hundreds of megabytes of events can end permanently unless you prepare for it.

Preparation has two parts. Raise `limits.max_event_read_bytes` past the session's size, and add server memory. Do both, and base the limit on your largest session rather than a typical one.